**We ramped our Claude API traffic up to full volume a while ago, then went quiet. That headroom is still ours, right? Or did we fall to zero?**

Neither is correct. The ramp limit, the cap on how fast your organization's token usage on a model can grow, is based on your peak per-minute usage in the recent past. After a stretch of lower usage it comes back down, so the level you reached earlier isn't kept permanently and returning straight to it can produce 429 errors.

It does have a floor, though. The ramp limit never falls under a starting amount, and that holds even for a model your organization hasn't called recently. Restart at a low rate and build up again from there.